A meeting scheduled over a trip to the airport is the kind of calendar conflict that Anthropic's proactive work agent catches early, along with an offer to adjust things. The same agent opens each day with a short message that may cover priorities, what changed overnight, and meeting prep such as a proposal to read, the people on each call, and a summary of recent discussions. Later in the day it separates urgent items from those that can wait. The opening message is called the morning brief, and it comes from Claude Duet.